**Q: So with Harvey Workflows, the agent runs on its own and the lawyer only sees the finished document at the end?**

No. Workflows, the product in which a Harvey agent guides users through complex legal tasks, takes a human-in-the-loop approach, meaning the user reviews and steers the work as it proceeds. Niko Grupen, Head of Applied AI at the legal AI company Harvey, explained it in Anthropic's case study on the company: "At every checkpoint you can step in—add, edit, delete, or reshape content—before giving it your stamp of approval." He added that "The Harvey system then comes up with the final work product from there." The final output therefore follows the user's approval of the intermediate content.